The colleague whose address was given as the contact for a research lab's plugin has moved to another team. Amara, who now looks after the plugin's listing in the Claude directory, is about to open a pull request to swap the address, since she knows the plugin's name and short description are changed by editing files.

The contact email is handled differently. Amara opens the plugin in the developer portal at claude.ai/directory/manage and goes to its **Settings** tab. Three things can be changed from there:

* which surfaces the plugin is listed on
* the contact email
* the developer's answer on whether the plugin collects or transmits user data

The name and short description still come from `plugin.json` and the README of the live version, so those two need a file edit and a newly published version.